**`actor` grouping with an empty tag filter**

Grouping by `actor` in place of `tags.claude_apps[cost_code]`, combined with a `claude_apps` filter whose value is empty, shows who has usage with no tag value. That reveals usage not assigned to a department. Written in a Usage and Cost Analytics API URL, the filter is:

```
tags[claude_apps][cost_code][]=
```

Use your own tag key where `cost_code` appears. Chat and session tag reports are in beta for eligible Claude Enterprise organizations.